# Worked Example: Taking Inventory of an Organization's Connectors

Suppose an administrator wants to review the connectors an organization has added, using the beta Organization API on the Claude Platform.

**Step 1: list everything.** The administrator calls List Connectors.

```
GET /v1/organizations/connectors
```

Results are ordered with the most recently added Connector first, so the newest additions appear at the start.

**Step 2: handle a volume error if one comes back.** The beta Connectors API defines an HTTP 400 error whose details object, `BetaTooManyConnectorsErrorDetails`, looks like this:

```json
{"error_code": "too_many_connectors"}
```

Two situations produce it. Either the organization has more connectors than the endpoint can list, or the `enabled` filter is in use and the organization has more connector tool restrictions than the endpoint can filter by. Sending the same call again will not help. The administrator reads the error message, which states whether listing without `enabled` will help, and drops the filter if it says so.

**Step 3: look at one Connector.** To retrieve a single one of the organization's Connectors, the administrator puts its ID in the path of Get Connector.

```
GET /v1/organizations/connectors/{connector_id}
```

**Step 4: interpret tool policies correctly.** Where the administrator meets a `BetaConnectorToolPolicy` object, it should be read as an upper limit set by an owner, namely the most that members may allow for one tool. A tool with its own entry is governed by that entry. For a tool without one, the `*` entry is the one that applies.